When a merger and acquisition report is missing needed details, an admission of the gap from Claude is more useful than a false statement. The prompt can supply the exact fallback wording:

```text
If you're unsure about any aspect or if the report lacks necessary information, say "I don't have enough information to confidently assess this."
```

Stating outright that uncertainty is acceptable can sharply lower the amount of false information Claude produces. This basic defense against hallucination (incorrect or context-inconsistent output) is known as allowing Claude to say "I don't know."